Message events from a workflow run's thread stay on that thread's own stream in Claude Managed Agents (beta). A workflow run executes a program that the agent wrote, with each agent in a separate thread. Four of the thread's events also arrive on the primary stream (the session's event stream): `session.thread_created`, `session.thread_status_running`, `session.thread_status_idle` and `session.thread_status_terminated`. The server sends thread webhooks for a run's thread just as it does for any child thread.